# Questions and answers: what the owner reads and what other skills consume

The content-strategy skill in Anthropic's Small Business plugin (GitHub repository anthropics/knowledge-work-plugins) produces a 30-day content brief. Some of what it handles is meant for the business owner and some is meant for other skills in the plugin.

**What does the owner see by default?**
The default is a visual artifact, meaning the brief rendered as an HTML page in the house style. The page leads with what to promote. It then gives the why behind each pick, with the supporting numbers in tabular-nums, and it makes a channel call for every push.

**Does the "Best for skill" output preference change that?**
No. For this skill, "Best for skill" also means the visual artifact, on the stated ground that the output "is a decision page, not prose."

**Is the JSON version a second deliverable?**
It is not. The structured JSON of the brief rides along with the HTML page unchanged, and its purpose is to serve as an input to other skills.

**Does anything else pass downstream?**
Product images from Shopify do. Shopify is one of two additional sources mapped in `reference/v2_sources.md`, and it provides per-SKU velocity, variant performance and product images that flow straight into asset generation.

**What is the other additional source?**
Stripe is the second one. The skill uses it for subscription and recurring revenue, where relevant.